**Client and server messages that do not depend on one transport**

A client that consumes tools, resources and prompts has to communicate with the server that exposes them. In the protocol that links Claude to outside services, the two do so through a set of message types, and no single transport is required to carry those messages. The term for this property is transport-agnostic, and it describes how communication works in the Model Context Protocol (MCP).